**Reference table: thinking that disappears from a Claude API response without an error**

A `thinking` block carries Claude's reasoning. Several situations leave it missing or blank while the request itself succeeds. The table separates them by what the response looks like.

| What came back | Condition | Action |
|---|---|---|
| Text with no thinking block | Adaptive thinking is in use and Claude could answer directly | Raise effort if more reasoning was needed |
| A tool call as the first block | `tool_choice` is `any` or names a tool | Switch to `auto` and state in the prompt when to call the tool |
| No thinking on one request of a tool loop | The thinking setting changed during the loop | Make the change between turns |
| A thinking block with a signature and no text, despite `display` `"summarized"` | The model is Claude Opus 5.6 or Claude Sonnet 5.6 | Read the stop reason, then return the block unchanged |

Two rows need comment. In the first, raising effort has a limit: a thinking block is not guaranteed at any effort level, so monitoring should not treat one missing block as a failure.

In the last row, the stop reason shows whether a refusal or the output limit ended the reasoning early. A normal ending is also possible, because Claude Opus 5.6 and Claude Sonnet 5.6 can emit an empty block in a response that completes as usual. In each of these cases the signature keeps the block valid, and it belongs in the next request with the rest of the assistant turn.